The Ordinal connector for Claude can set up what its marketplace listing calls team engagement. This means scheduling likes, comments and reposts from teammates' profiles for when a post goes live. Ordinal is a LinkedIn-first social media platform for B2B teams, and the connector's tools include `ordinal_list_engagements` and `ordinal_manage_engagements`.